An orchard cooperative's harvest-report generator needs to know which workspace to run in, and the developer knows it only by its display name. Old chat threads and a teammate's config file have turned up nothing trustworthy.

What the Claude API expects in the `anthropic-workspace-id` header is the workspace's ID, and Claude Platform offers two places to get it. For a one-time lookup, the Workspaces page in the Claude Console (`platform.claude.com/settings/workspaces`) has an **ID** column, and the default workspace is listed there with the rest.

For a lookup in code, List Workspaces in the Admin API returns workspaces too. It leaves out the default workspace unless the call passes `include_default=true`, so a report generator meant for the default workspace needs that parameter. The Admin API request itself must not carry the `anthropic-workspace-id` header, because the Admin API refuses it.